Because Anthropic can change the format of Verification Portal enrollment URLs, code should pass the link along exactly as received, without parsing it or assembling its own. The link and its expiry time come from the Claude API call `POST /v1/user_profiles/{id}/action_urls`, in the `url` and `expires_at` fields:

```json
{
  "type": "user_profile_action_url",
  "url": "https://portal.anthropic.com/enroll?enrollment_token=...",
  "expires_at": "2026-03-15T11:00:00Z"
}
```

The `type` value that labels this response is `user_profile_action_url`.